**Sender allowlist in Claude Code's Telegram, Discord, and iMessage channels**

The sender allowlist is the access check that the Telegram, Discord, and iMessage channel plugins for Claude Code apply to direct messages. A channel is an MCP server that pushes events into a running Claude Code session, and channels are in research preview. Each of these three plugins compares an incoming direct message against its list of allowed senders. Someone else's direct messages get through to your session only once you have put that person on the list.